# Side by Side: The Prompt Cache and the Preserved-Thinking Check

Two Claude API mechanisms react to edits of a conversation's history. The prompt cache reprices an unchanged prefix. The preserved-thinking check, which only some models run, binds every thinking block to the conversation that produced it.

| Change | Prompt cache | Preserved-thinking check |
|---|---|---|
| Editing `system`, `tools` or earlier messages | Restarts | Earlier reasoning is invalidated |
| Changing top-level `effort` | Treat as starting over | Outside the check |
| The API drops a thinking block | Messages cache changes from that block onward | Opt-in result of a failed check |

Besides `effort`, the check leaves out `max_tokens`, `tool_choice` and `cache_control` markers. On the cache side, two more content-level breakers exist: dynamic content above a breakpoint, and every context-editing pass.

**One discipline for both.** The edits that invalidate reasoning are the same ones that restart the cache. Holding `system` and `tools` fixed for the session and treating `messages` as append-only therefore guards both at once.

**Different penalties.** A broken cache raises the bill. A failed check is harsher: where it is enforced, the default is to reject the request. A request field lets the developer have the failing blocks dropped instead. That field requires a beta header, and so does the list of dropped blocks in the response. The dropped blocks go unbilled, but the session can still end up costlier, because the model may think again to rebuild them.

Model coverage and failure behavior change with releases; the current rules are at `https://platform.claude.com/docs/en/build-with-claude/preserved-thinking/prefix-checks.md`.